Structured outputs are not available with Claude Fable 5.2 (`claude-fable-5-2`) in a CMEK organization, meaning an organization that uses CMEK. The condition concerns the organization making the call. A developer planning a migration from Claude Fable 5.1 should find out whether the organization uses CMEK before relying on structured outputs with the newer model.